The pivot fact sequence is section V of the outline template in `/deposition-prep`, a skill in the litigation-legal plugin of Anthropic's claude-for-legal repository. Its goal is the thing the case turns on. The template calls it the tightest section: every question is a yes/no, and every question establishes one fact, in order to "build the box."

```markdown
## V. [Pivot fact sequence]

**Goal:** [The thing the case turns on]

[This is the tightest section. Every question is a yes/no. Every question establishes one fact. Build the box.]
```